**Q: The Datadog plugin for Claude Tag mentions `$DD_API_KEY`, so I need to fill that variable with my real key for it to work, yes? I can't find setup steps anywhere.**

No. Plugins in the `anthropics/claude-tag-plugins` repository contain no auth setup instructions, because the runtime handles authentication. It injects credentials into outbound requests. The environment variables that the plugins reference, such as `$DD_API_KEY`, `$ATLASSIAN_API_TOKEN` and `$BQ_TOKEN`, exist only to keep requests well-formed, and they may hold placeholder values. Real credentials are meant to be configured through the runtime's secret injection mechanism, and the repository's README says never to commit them.